**How to prepare a client that lets operators choose the Claude model**

Suppose a Python service on the Claude API reads its model ID from configuration and renders videos through a slow custom tool. It wants async tools: a running result (`status: "running"`) right after the call, a late result when the render finishes, and this entry in `tools`:

```json
{ "type": "wait_20261101", "name": "wait" }
```

1. **Update the SDK.** The latest version has the types for the wait tool and for `status` on a `tool_result` block.

2. **Know the supported IDs.** Claude Opus 4.8 and newer models support the feature. Those are `claude-haiku-5-5`; `claude-sonnet-5`, `claude-sonnet-5-5` and `claude-sonnet-5-6`; `claude-opus-4-8`, `claude-opus-5`, `claude-opus-5-5` and `claude-opus-5-6`; `claude-mythos-5`, `claude-mythos-5-1` and `claude-mythos-5-2`; and `claude-fable-5`, `claude-fable-5-1` and `claude-fable-5-2`.

3. **Check the configured model in code.** An operator may pick a model released after that list. On the Claude API, the Models API reports `capabilities.async_tools.supported` for a model, so read that value before the first request.

4. **Keep a plain path for older models.** A model older than Claude Opus 4.8 returns a 400 error for a request with the wait tool, a running result or a late result. Even the `wait` entry alone triggers it, so leave the entry out and answer each call with an ordinary result once the render is done.

5. **Raise the retries.** Give the client `max_retries=10`. At the default of 2, a brief API overload can end the tool loop within seconds, and the loop's `finally` block then stops renders that are still running.